**Q: I run fund accounting, so pitch decks aren't much use to me. What does Claude for Financial Services offer for the back office?**

The `anthropics/financial-services` repository lists four agents under "Fund admin & finance ops." The Valuation Reviewer ingests GP (general partner) packages, runs the valuation template and stages LP (limited partner) reporting. The GL Reconciler, for the general ledger, finds breaks, traces their root cause and routes them for sign-off. The Month-End Closer covers accruals, roll-forwards and variance commentary. The Statement Auditor audits LP statements before distribution. Per the README, the agents do not post to a ledger, and every output is staged for human sign-off.